**`screenshot`, `zoom`, `cursor_position`, `wait`: the tools to auto-approve**

`screenshot`, `zoom`, `cursor_position` and `wait` have no effect on the desktop. A fail-closed `confirm` callable for the beta computer toolset (Claude Python and TypeScript SDKs) approves just these four and sends every other tool to a person. The reverse design, asking only about a named set, lets all remaining tools through, even ones introduced later. `askUser` in this TypeScript version is your own prompt function.

```typescript
import type { BetaComputerConfirmContext } from "@anthropic-ai/sdk/helpers/beta/toolsets";

const NO_EFFECT = new Set(["screenshot", "zoom", "cursor_position", "wait"]);

async function confirm(ctx: BetaComputerConfirmContext): Promise<boolean> {
  if (NO_EFFECT.has(ctx.member)) {
    return true;
  }
  return askUser(`Allow the "${ctx.member}" tool?`);
}
```